While cleaning up an old project, Anil, a backend engineer at a small startup, finds that a deposit of digital dollars made long ago never completed. The command history shows it was a Circle CLI Gateway deposit run with the option `--method eco`, and the request has since expired.

The Circle Skills plugin for Claude includes recover-eco-funds for this narrow case. The skill recovers USDC, a stablecoin, from a legacy Circle CLI Gateway `--method eco` deposit, with one condition: the deposit's fixed refund recipient is the SCA's backing EOA, in the words of the skill's description. It is meant for legacy Eco intents, including ones that are stuck or expired. Anil's expired intent matches, so his next step is to confirm that the refund recipient condition holds before relying on the skill.